**Q: Strongest confrontation: open with it or save it? What does the litigation-legal deposition-prep skill advise?**

Open with it. The deposition-prep skill in Anthropic's litigation-legal plugin advises leading with the strongest confrontation for two reasons: the witness is freshest at the start, and the transcript's opening pages are the ones a judge or jury is most likely to see. For adverse witnesses, the skill says the tightest questions go in the tightest sequences, and "Everything else is scaffolding." If you are preparing a rebuttal closing after the deposition, it calls for stricter calibration still, because the tribunal remembers the first two minutes and the last two.